**`zoom` takes four numbers in a fixed order**

`zoom` crops part of the viewport, upscales it and returns it as an `image` block. It belongs to the Claude API's browser use tool (`browser_toolset_20260801`) and serves cases where a `screenshot` leaves text or controls too small to inspect. The `region` input lists four viewport-pixel values in the order `[x0, y0, x1, y1]`:

```json
{ "region": [100, 200, 400, 320] }
```

The API doesn't validate coordinates, so your executor should check them against its viewport.